An IT administrator at a regional university, Grace, is building a small internal form for editing her organization's Claude API keys. She needs to know which inputs to put on the form and whether staff must fill in every one.

The form maps onto Update API Key, a beta endpoint of the Claude API called as `POST /v1/organizations/api_keys/{api_key_id}`. Its JSON body has two parameters: `name`, the key's name, and `status`, the key's status. Neither is required, and each also accepts null. Grace's form therefore needs two fields, both of which can be left blank. A request may carry only one of them:

```json
{"name": "Library chatbot key"}
```

or both:

```json
{"name": "Library chatbot key", "status": "active"}
```